**Does zero data retention cover Claude Managed Agents sessions? And do the transcripts disappear once a session finishes?**

Claude Managed Agents, currently in beta under the header `managed-agents-2026-04-01`, is not eligible for zero data retention (ZDR). A single exception exists: self-hosted Managed Agents under Legacy ZDR.

As for transcripts, they don't vanish when the agent stops working. A session is a stateful resource, and its transcript persists until you delete it. If you want a transcript gone, deleting it is an action you take yourself; waiting for the work to finish won't remove it. Unless your deployment is self-hosted and falls under Legacy ZDR, treat Managed Agents as outside ZDR.